**How unwanted writes were caught in the support-desk as-tool run**

An extra write on tasks t01 to t12 would have surfaced only in `compare.py`'s list of tasks whose writes changed, a gap that the as-tool plan for the support-desk example in Anthropic's single-agent-loop-kit recorded on 2026-10-09. Direct checks for unwanted writes existed on eight tasks. Three of them, t03, t05 and t06, used `forbidden_actions`. The other five, t13 to t17, carried the setting that t01 to t12 lacked, `only_expected_writes`.